**Conditions for proxy-only egress on the Claude apps gateway**

Proxy-only egress, the mode where the Claude apps gateway (v2.1.277 or later) sends unresolved hostnames to a forward proxy, stays off unless the gateway's environment meets all three conditions:

1. `HTTPS_PROXY` or `HTTP_PROXY` is set.
2. `NO_PROXY` and `no_proxy` are empty.
3. `CLAUDE_GATEWAY_ALLOW_LOOPBACK` isn't turned on.

Where the platform injects `NO_PROXY` or `no_proxy` into pods, set both to an empty value on the gateway container. Enable the mode only behind a proxy whose allowlist is at least as strict as the gateway's own check.